An appraisal agent on Claude Fable 5.1 looks up a parcel ID, then pulls dozens of comparable sales. The developer wants the sales lookups batched every time, but never before the ID exists.

Claude's latest models already have a high success rate at parallel tool calling, and this prompt can raise it to about 100 percent:

```text
<use_parallel_tool_calls>
If you intend to call multiple tools and there are no dependencies between the tool
calls, make all of the independent tool calls in parallel. Prioritize calling tools
simultaneously whenever the actions can be done in parallel rather than sequentially.
For example, when reading 3 files, run 3 tool calls in parallel to read all 3 files into
context at the same time. Maximize use of parallel tool calls where possible to increase
speed and efficiency. However, if some tool calls depend on previous calls to inform
dependent values like the parameters, do NOT call these tools in parallel and instead
call them sequentially. Never use placeholders or guess missing parameters in tool
calls.
</use_parallel_tool_calls>
```

The last sentences cover the parcel ID: a call that supplies another call's parameters goes first, and nothing is guessed. Placement matters on Claude Fable 5.1 in long agent loops, where the instruction is sent as a turn-scoped system message after each round of tool results.